**Q: I've been looking for the state file where commercial-legal tracks the currently active matter. There has to be one somewhere under `matters/`, right?**

There isn't one. The commercial-legal plugin in Anthropic's claude-for-legal repository keeps no separate state file for this. The single source of truth is the `Active matter:` line under `## Matter workspaces` in the practice-level CLAUDE.md, found at `~/.claude/plugins/config/claude-for-legal/commercial-legal/CLAUDE.md`. Running `/commercial-legal:matter-workspace switch <slug>` edits that line. Running `/commercial-legal:matter-workspace none`, which detaches from any active matter, sets it to:

```
Active matter: none — practice-level context only
```

Reading that one line is enough to tell which matter is active, or that no matter is.